**I've integrated a few Zoom APIs before, so I assume the Cobrowse SDK API also has POST or DELETE endpoints for managing sessions. Right?**

Not according to the Zoom Cobrowse SDK API reference in the partner-built Zoom plugin, from Anthropic's knowledge-work-plugins repository. That inventory counts 4 endpoint operations on 4 path templates, and every one of them is a GET request. It lists no POST or DELETE operation. All four are grouped under one tag, Sessions:

```
GET /cobrowsesdk/live_sessions
GET /cobrowsesdk/past_sessions
GET /cobrowsesdk/sessions/{sessionId}
GET /cobrowsesdk/sessions/{sessionId}/users
```

They list live sessions, list past sessions, get the details of one session and list a session's users. Each path template carries exactly one operation.